Check for an existing result first: that is the rule for client code that executes a subagent's waiting calls in a Claude Managed Agents (beta) session with async tools. A call may already have been closed by the server or denied by you when its event turns up, and starting it then would be a mistake. The early signal is a copied error result on the primary thread's stream, which might be absent for a subagent whose thread has been archived.